After Claude Code edits a codebase, you may want the new code checked for missed reuse, weak quality, inefficiency and departures from the team's `CLAUDE.md` rules. One request covers all of these, because several agents can examine the changed code in parallel in a single pass. The bundled skill that does this is `/simplify`. It comes with the CLI, and you trigger it by adding it to the end of a prompt:

```
> make this code change then run /simplify
```